A kiosk at a hardware store streams answers from `claude-sonnet-5-6`. Its code decides what a block is at `content_block_start`, sees an empty `thinking` block, discards it, and never shows the agent's notes between tool calls.

These notes are progress updates (beta), requested with thinking `display: "updates"` and the beta `thinking-display-updates-2026-08-18`. An update opens with nothing in it:

```sse
event: content_block_start
data: {"type":"content_block_start","index":1,"content_block":{"type":"thinking","thinking":"","signature":""}}
```

The text follows in `content_block_delta` events of type `thinking_delta`. A `signature_delta` comes next, then `content_block_stop`, and only after that does the tool call's `content_block_start` arrive.

The kiosk should hold its decision and treat the block as an update once one of its deltas carries text. Its timeout also needs slack, because several seconds of silence before an update is normal.